Looking for a partner's sample of Claude driving a browser or desktop through the beta toolsets in Anthropic's Python and TypeScript SDKs? Three GitHub locations have it, one per partner. E2B keeps its example in the `e2b-dev/e2b-cookbook` repository at `examples/anthropic-computer-use-orangehrm-js`. Browser Use placed its quickstart at `examples/integrations/toolsets-for-claude` in `browser-use/browser-use`. For Browserbase, go to the repository named `browserbase/claude-cua-toolset`.